The **Token issuer** selector in the Claude Console's **Connect workload** wizard chooses which Microsoft Entra issuer is registered for Workload Identity Federation, the mechanism that lets an Azure workload exchange an Entra token for Claude API access. It should reflect the version of the tokens Entra issues to your workload. Select **v2.0 (login.microsoftonline.com)** for v2.0 tokens and **v1 (sts.windows.net)** for v1.0 tokens. The selector defaults to v1.